**Team conventions: four rules for Go services on Claude Managed Agents**

These rules cover Go code that calls Managed Agents through the Anthropic SDK's `client.Beta` namespace. An agent is the persistent object that holds a model, system prompt and tools, and a session is started against one by ID.

**Rule 1: Definitions live in the repository.**
*Do:* describe agents and environments as version-controlled files and sync them with `ant apply`, a command of the Anthropic CLI.
*Why:* this is the recommended route, ahead of creating them in code.

**Rule 2: In-code creation needs a reason.**
*Do:* call `agents.New` from Go only when provisioning has to be programmatic, and in production run that call during setup.
*Don't:* place it in the request path.

**Rule 3: One stored ID serves all sessions.**
*Do:* save the agent ID and pass that same value to each `sessions.New` call.
*Why:* agents persist after creation, so a new request calls for a new session against the agent that already exists. A service that handles a thousand requests with one agent makes the create call once.

**Rule 4: Unknown bindings get looked up.**
*Do:* consult the Go SDK repository or the relevant documentation page whenever a class, method, namespace, field or behavior is unfamiliar.
*Don't:* guess, derive a Go field from a cURL payload, or translate a name from another language's SDK.

*For reviewers:* a pull request that adds `agents.New` should state where it runs and why `ant apply` does not fit, and one that adds a new SDK identifier should state where the name was confirmed.